The 1099-NEC candidates table in tax-season-organizer, a skill in Anthropic's Small Business plugin, has five columns: payee name, total paid, data sources, W-9 status, and notes. W-9 status takes one of three values: on file, missing, or unknown. After the table comes a separate missing W-9 action list. It is numbered, names the contractors who need to provide a W-9 form before filing, shows the amounts paid, and includes a reminder to request the form.